**Q: The clinical-trial-protocol-skill wrote the statistics section and researched FDA guidance for us. So we can skip the biostatistician and the early FDA meeting, can't we?**

You can't. The clinical-trial-protocol-skill in the anthropics/life-sciences repository does research FDA guidance and generate protocol sections on statistics, but its disclaimer names both of those shortcuts and rules them out. The generated protocol is not a substitute for professional biostatistician review, and it is not a substitute for an FDA Pre-Submission meeting. The skill goes further and lists both items as required before proceeding with a clinical study, with the biostatistician's review including validation of the sample size.